**Deciding whether to read "Claude for the financial industry"**

Someone at a financial firm who is weighing Claude can check a few questions against "Claude for the financial industry," a guide for such firms that Anthropic publishes on claude.com. The guide is marked as a 24-minute read.

**Do you need an overview of the products?** The guide walks through each product, so it suits a reader who wants to see them covered one after another.

**Are you looking for examples from peers?** Customer examples are part of the guide, and Anthropic draws them from across the financial industry.

**Is your question about adoption within your own organization?** Tips on rolling out Claude inside a firm are the guide's third component, alongside the product walkthrough and the customer examples.

**Do the pressures it names match yours?** Anthropic frames the guide around executives who are contending with pressure on margins, on talent and on regulation. In Anthropic's telling, these leaders are embracing AI technology as a way to get answers that are both faster and better. A reader whose concerns fall under one of those three headings is in the situation the guide describes.

**Whose view of the market does it present?** The statement that AI is rapidly transforming financial services is Anthropic's claim, made in the guide's opening lines. The same attribution applies to its description of how executives are responding to margin, talent and regulatory pressure, so anyone quoting either point should credit it to Anthropic's guide.